Some joins through the Zoom Meeting SDK for Web fail because an identity detail is missing. A webinar that requires an email needs `userEmail` among the join params, and the error is `3000` EMAIL_REQUIRED. A meeting that requires registration needs the `tk` token from the registration API (`3099` REGISTRATION_REQUIRED). Where Zoom login is required, a ZAK token provides the authenticated join (`3100` LOGIN_REQUIRED). A webinar needing its host or alternative host is started with host credentials (`3624` HOST_EMAIL_REQUIRED). The Zoom plugin for Claude documents all four in its error-code reference.